**The session list gives me one cost figure per Claude Managed Agents session. Any way to see how it built up, or how it splits across threads?**

Open the session in the Console session viewer and press `d` to toggle the Inspector side panel. It has five tabs (Session, Events, Tools, Resources, Threads), and two of them show cost.

The **Session** tab charts cumulative cost against the budget, alongside the session's details and metadata. The **Threads** tab gives cost per thread, which answers your second question. When you compare spend with the budget you configured, remember that a Managed Agents budget amount is in cents, so "500" is $5. The viewer is open to Developers and Admins only.